**Which group configuration a member receives**

Group configurations, an Enterprise plan feature of Claude Code server-managed settings that isn't yet available with HIPAA enabled, are assigned at most one per member, and that one is identical on all of the member's devices. A member who belongs to groups with configurations receives whichever ranks highest. Everybody else receives the catch-all configuration, provided one has been set. That includes a member whose only group with a configuration was deleted.